**Where do I list a second beta when my Python call already uses the MCP connector?**

Add it to the same `betas` list. Claude's MCP connector (beta) takes one `mcp-client` header, and betas for other features sit beside it. In the Anthropic Python SDK, with `client`, `mcp_servers` and `messages` already defined:

```python
response = client.beta.messages.create(
    model="claude-opus-5-6",
    max_tokens=1024,
    betas=["mcp-client-2026-09-15", "inline-tools-2026-09-15"],
    mcp_servers=mcp_servers,
    tools=[{"type": "mcp_toolset", "mcp_server_name": "example-mcp"}],
    messages=messages,
)
```

Over plain HTTP, beta names go in the `anthropic-beta` header, separated by commas. Keep the MCP entry to one value your platform accepts: pairing `mcp-client-2026-11-21` with a second `mcp-client` name returns a 400 error.